Headers print correctly, yet a hiking-trail summarizer never shows Claude's text. Its author opened the request with `.with_streaming_response` from the Anthropic Python SDK, read a header, and left the block. Nothing is broken: this property reads the response body only when the code calls a reading method.

Three methods fetch the body all at once: `.read()`, `.text()`, and `.json()`. A fourth, `.parse()`, produces the object that the method normally returns, which for `messages.create()` is the message that the summarizer wants. The app runs on the async client, so the required context manager is `async with`, and each of those four calls takes `await`:

```python
from anthropic import AsyncAnthropic

client = AsyncAnthropic()


async def summarize() -> None:
    async with client.messages.with_streaming_response.create(
        max_tokens=1024,
        messages=[{"role": "user", "content": "List gear for a day hike."}],
        model="claude-opus-5-6",
    ) as response:
        message = await response.parse()
        print(message.content)
```

On the synchronous client, drop `async` and `await`.